A customer-support chatbot on the Claude API has been tuned against an eval in which another model grades its replies. Every time a prompt revision makes the replies longer the score rises, although the support staff find the extra paragraphs useless.

The pattern fits verbosity bias. Claude Platform's eval guidance warns that LLM judges, models used to score outputs, reliably prefer longer answers unless they are told otherwise. A judge prompt that never mentions length therefore tilts the eval toward whichever variant writes more.

The fix belongs in the judge's prompt: state that length is not to be rewarded for its own sake. The developer adds a sentence such as "Do not give credit for length in itself," then regrades the existing short and long replies to see whether the longer ones still come out ahead.